A handling rule for scored-in zeros has to be settled before variant scores are compared in `/claude-api hillclimb`, the workflow that tunes a Claude-powered app against a fixed eval. Scored-in zeros arise because some harnesses assign a score of zero to an infrastructure failure instead of raising an error. Their transcripts give them away through infra markers: retries exhausted, stall ceilings, or empty outputs. These cases belong in the harness/infra bucket next to cases that errored outright, not among the model's own failures.